**Q: Going by the name, `/roadmap-update` in Anthropic's Product Management plugin only edits a roadmap I already have. So I'd need to build the first version myself?**

The name is narrower than the command. In Anthropic's Product Management plugin, `/roadmap-update` can create a product roadmap as well as update or reprioritize an existing one, so it can produce that first version.

It supports three roadmap formats: Now/Next/Later, quarterly themes, and formats aligned with OKRs (objectives and key results). Dependency mapping is supported along with these formats. A team that plans by quarter and a team that sorts work into Now, Next, and Later would both use the same command.